`x-claude-code-prompt-id` is a header that Claude Code 2.1.283 (September 25, 2026) added to its gateway hint headers. It lets an LLM gateway group the requests that serve one user prompt. The header is opt-in, and it is turned on by setting an environment variable to `1`:

```bash
export CLAUDE_CODE_GATEWAY_HINT_HEADERS=1
```